Developers at a fintech startup often keep four or five Claude Code sessions open at once. The company's Owner on the Team plan worries that someone who once chose quicker, pricier responses carries that choice into every one of those windows, and she doesn't want to edit each laptop's configuration.

The `fastModePerSessionOptIn` setting fits. It makes each session start with fast mode (the higher-speed, higher-cost configuration) off until the user runs `/fast` in that session, which helps control costs where people run multiple concurrent sessions. Owners on Team or Enterprise plans can deploy it organization-wide through server-managed settings:

```json
{
  "fastModePerSessionOptIn": true
}
```

One consequence comes with this route. When managed settings set the key, `/fast on` works only in an interactive terminal session. In non-interactive mode, the VS Code extension, cloud sessions and anywhere else, it's refused with a message that the organization has disabled fast mode.